One choice for the `display` field in a Claude API thinking configuration streams nothing readable during the thinking phase. This choice affects what is sent and leaves the reasoning alone: the thinking still runs in full, neither skipped nor shortened. Its possible benefit lies in what comes next, since the final text that follows the thinking can start sooner. Turning thinking off is a different lever, a tradeoff, the kind that exchanges dollars, capability or answers for seconds.